**Q: My MCP client gets a `requestState` string back from a server. I was planning to decode it and show the user how far along the call is. Any reason not to?**

Yes, the design forbids it. In SEP-2322, the Model Context Protocol proposal for Multi Round-Trip Requests (created 2026-02-03), `requestState` arrives in an `InputRequiredResult`, the reply a server sends when it needs more information. The client must treat that string as an opaque blob and must not interpret it in any way. Your client's job is to echo it back when it retries the original request. Because the state travels out to the client and returns with the retry, the server can stay stateless. SEP-2322 is a Final, historical record, so check the current MCP specification for later changes.